Kenji has been told to build a test set for his company's analytics agent. Writing hundreds of questions by hand is out of reach, and he isn't sure where good ones would come from.

Anthropic deploys two kinds of offline evals (question/answer pairs) for its own analytics agent, and Claude does the drafting for both. Dashboard-based evals are auto-generated by Claude and then human validated, and they cover the most common stakeholder questions. Long tail evals come from feeding Claude business context, such as roadmaps and table docs, and having it generate plausible questions across the rest of the domain. A further supply comes from users: Anthropic's data team continuously harvests every case where a stakeholder corrects the agent in a thread, because each correction is a candidate eval.